**Which SDK versions were tested for Claude file uploads**

A developer who wants a tested starting point for letting a Claude connector's tool accept a user's file should pick the library version with care. Version 1.32.2 of `@modelcontextprotocol/sdk`, which the MCP server quickstart for Claude uses, supports neither uploads nor downloads. Anthropic's upload samples for the experimental `io.modelcontextprotocol/files` extension were run on other packages. The Python one ran on `mcp` 2.3.0. The TypeScript one was served through `createMcpHandler` and ran on `@modelcontextprotocol/server` 2.4.0.